**Field glossary: event payloads in Claude Managed Agents**

These terms appear in the JSON that a client exchanges with a session in Claude Managed Agents, a beta API (`anthropic-beta: managed-agents-2026-04-01`).

**`events`.** The array that wraps everything in a SendEvents request body. Each item declares its kind in `type`.

**`content`.** An array of blocks. On a `user.message` event it holds what the user says, such as `{"type": "text", "text": "Hello"}`. On a `user.custom_tool_result` event it holds the tool's output, such as `{"type": "text", "text": "Result data"}`.

**`custom_tool_use_id`.** The field of a `user.custom_tool_result` event that names the tool call being answered. A value looks like `sevt_abc123`.

**`is_error`.** A boolean on the same tool result event:

```json
{
  "type": "user.custom_tool_result",
  "custom_tool_use_id": "sevt_abc123",
  "content": [{ "type": "text", "text": "Result data" }],
  "is_error": false
}
```

**`description`.** The statement of the task on a `user.define_outcome` event, for example "Build a DCF model for Costco in .xlsx".

**`rubric`.** A required field of `user.define_outcome`. It takes one of two shapes: inline text, written `{type: "text", content}`, or a reference to a file, written `{type: "file", file_id}`. The `content` key inside a text rubric is a separate field from the event-level block array described above.

**`outcome_id` and `processed_at`.** Two fields that come from the platform. After a client sends `user.define_outcome`, the event is echoed back carrying both of them.